A recycling company's people-operations app shows each new hire a deadline for joining the company's Claude Enterprise organization. The developer has been guessing that date by adding a fixed number of days, and wonders whether to send it along with the request.

The deadline comes from the Admin API. `POST /v1/organizations/invites`, called with an Enterprise Admin API key, returns an invite object whose `expires_at` is assigned by the server. The caller does not choose it, so the app should store and display the returned value.

```json
{
  "type": "invite",
  "id": "invite_01QrStUvWxYzAbCdEfGhIj",
  "email": "newhire@example.com",
  "role": "managed",
  "invited_at": "2026-07-06T16:20:11Z",
  "expires_at": "2026-07-27T16:20:11Z",
  "accepted_at": null,
  "status": "pending",
  "rbac_group_ids": ["rbac_group_01UvWxYzAbCdEfGhIjKlMn"]
}
```

The `type` is `"invite"` and the `id` begins with `invite_`. A newly created invite reports `status` as `"pending"` and `accepted_at` as `null`, so the app's column for the acceptance time must allow an empty value.